**Q: I've written a few hookify rules for file edits, and my understanding is that `old_text` only exists for Edit, not for Write. Is that correct? What else can I check?**

That is correct. In the hookify plugin from Anthropic's claude-plugins-official repository, a rule with `event: file` can name four fields in its conditions, and three of them are tied to particular tools:

- `file_path` is the path to the file being edited.
- `new_text` is the new content being added, for Edit and Write.
- `old_text` is the old content being replaced, for Edit only.
- `content` is the file content, for Write only.

A condition on added text that should cover both Edit and Write therefore uses `new_text`, since `old_text` and `content` each apply to a single tool.